**In progress** and **Taking longer than expected** both describe a cloud account that is already linked in Claude Platform's Verification Portal. The first means that Anthropic is still sharing your organization's existing user profiles with the account, and all you do is wait. The second means that the sharing has stalled. If the second status stays, contact your account team or Anthropic support.